The `user_id` key in a Claude Messages request's `metadata` object, written `metadata.user_id`, can hold an identifier for the individual behind the request. It's useful because a company's user profile represents the company as a whole, not whichever person sent the prompt. Setting it is optional and makes sense when the request comes from one person you can identify. Don't confuse it with the `metadata` field on the user profile itself, which is separate.